The unified Claude experience, which combines Claude chat and Claude Cowork, starts every conversation as a chat. A simple question still receives a quick answer. If the task turns out to require running code or working with files, Claude carries on in the cloud and then returns the finished result, such as a document, an analysis, or a deck.